Claude Opus 5.6, Claude Opus 5.5 and Claude Opus 5 form the 5-series of the Opus family. Their aliases, the model IDs recommended for the Claude API, are `claude-opus-5-6`, `claude-opus-5-5` and `claude-opus-5` in that order. Every one of them is Active and offers a 1M-token context window with a 128K-token max output. A raw HTTP request to the Models API returns the live record for one of them:

```bash
curl https://api.anthropic.com/v1/models/claude-opus-5-5 \
  -H "x-api-key: $ANTHROPIC_API_KEY" \
  -H "anthropic-version: 2026-10-21"
```